**Q: Claude Code is installed. How do I sign in? I also have an Anthropic API key exported in my shell, so can I avoid the browser step?**

The standard way to log in is to start Claude Code and follow the browser prompts:

```bash
claude
```

Your key can replace that step under two conditions. The key must be set in the `ANTHROPIC_API_KEY` environment variable, and you must approve it when Claude Code asks whether to use it. When both are true, Claude Code skips the login prompt. Having the variable set is therefore only half of it, since Claude Code asks for your approval of the key.